Cancelling a request that carries task metadata also puts its task into `cancelled` status in the experimental tasks design for the Model Context Protocol (MCP). The cancellation refers to the original request ID, and the task's status change follows from it, so cancelling requests and managing a task's lifecycle remain distinct concerns. The message responsible is `notifications/cancelled`, as described in SEP-1686, the Tasks proposal created on 2025-10-20. That proposal is now a historical record, and the current MCP specification holds the authoritative requirements.